An early look at 30 of 50 finished cases might put a new variant ahead of the baseline, and the remaining 20 might put it behind. Because the sign of a result can reverse as the batch completes, the `/claude-api hillclimb` loop for Claude-powered apps holds a round's score back until all cases are in. A user who insists on a figure mid-run can be given one, but only with a flag marking it as partial, written in the form `N/total`.